**Long list gets cut off in my inline MCP App on mobile**

*I've always solved this on the web by wrapping the list in a scrolling container. In Claude on mobile the bottom of my card is just clipped. What's the right approach?*

An internal vertical scroll container is the wrong tool for an inline MCP App, one rendered directly in the conversation. On mobile, the Claude host caps inline height and clips content that exceeds it. Vertical pans that start inside the app also go to the conversation scroll on touch devices.

Choose between two designs. You can fit the inline app to its content height, with content short enough to avoid clipping. If the app needs its own vertically scrollable viewport, request fullscreen presentation with `ui/request-display-mode` instead of rendering inline.